Twenty hours, counted from when the check started, is how long a risk detection check stays open if a self-hosted Claude Managed Agents server crashes while running it. New checks are blocked for that time. Switching risk detection off and back on won't remove the stuck check, so let it clear by itself. During the wait, the server log can show `waits for an open run`.